**The S2 rule "do NOT use JS Date"**

"Do NOT use JS Date" is the datetime rule in section S2 of the rulebook for migrating toml 0.10.2 to TypeScript. Translation A followed it with tz.ts class stubs (components plus raw offset) that could reproduce Python outputs like `2020-01-02T03:04:05+02:00` and naive datetimes. Translation B, the scratch port, used `Date` with `toISOString()`, always UTC with milliseconds: `2020-01-02T01:04:05.000Z`. B rebased non-UTC offsets, could not express naive datetimes, could not represent date-only or time-only types, and dropped the `_dump_time` local-time rule. The run1-toml difference report in Anthropic's `code-migration-kit-with-claude-code` repository ruled "rulebook right", decisively.